**Q: Surely reflection beats grepping a binary if I want the real type names in the Claude API C# SDK? `strings` feels like a hack.**

For finding class and property names, `strings` is fast and sufficient:

```bash
strings ~/.nuget/packages/anthropic/*/lib/*/Anthropic.dll | grep -i <term>
```

Replace `<term>` with a fragment such as `websearch`. The precise-looking alternative, a small program that dumps members through reflection under `dotnet run`, costs more than it appears to. Its first compile is slow enough that many environments push it into the background, and you end up in a polling loop waiting for output. Take the names that `grep` finds, write them into `Program.cs`, and let the compiler flag any wrong member. One limit applies: snake_case wire names such as `stop_reason` do not show up in `strings` output.